**Rolling Claude out in Slack one department at a time**

Tomasz administers software for a university press on a Claude Enterprise plan. He wants the editorial team to try Claude in Slack first, while sales and finance wait. His workaround so far is a spreadsheet of approved names that nothing enforces.

Claude Tag, the product behind Claude in Slack, can enforce this by role. On Enterprise plans, an Owner can set **Restrict to roles with Claude Tag access**, which limits Claude to members whose role grants the **Claude Tag in Slack** capability. If the editors' role grants that capability and the others' roles don't, only editors can invoke Claude, in channels and in DMs.

The Owner sets it on the **Advanced** tab of the **Slack** page, reached from the **Slack** row on the **Channels** tab under **Claude's access**.